**`Anthropic.Models.Beta.Skills.BetaSkill` in the C# SDK**

`BetaSkill`, in the namespace `Anthropic.Models.Beta.Skills`, became the Skill object of the Anthropic C# SDK's beta Skills service in version 12.44.0 (2026-08-27). It is what `client.Beta.Skills.Create()`, `Retrieve()` and `List()` return, and it took the place of three separate response types. Skill versions were given new types in the same release.

```text
SkillCreateResponse, SkillRetrieveResponse, SkillListResponse -> BetaSkill
Version*Response -> BetaSkillVersion, BetaDeletedSkillVersion
```